Before signing off a restaurant client's month, Gareth, a senior reviewer, asks a simple question: does what the team posted to the ledger agree with what the restaurant's till system reports, and if something was left out, what was the reason?

The tie-out function of the Numbers Game – Square plugin for Claude answers both parts. A tie-out here means comparing Square's totals with what was booked into the client's books. Alongside the comparison, it shows what was held back and why. Gareth can ask Claude to tie out the restaurant's Square activity and then read the totals against the booked amounts, with the held-back items and their reasons in view. The plugin's tool list includes `square_tie_out`.